Before completing a PDF form with Anthropic's example PDF Agent Skill, Claude has to learn what kind of form it has. Running `python scripts/check_fillable_fields <file.pdf>` answers that. If the document does have fillable fields, the next command is `python scripts/extract_form_field_info.py <input.pdf> <fields.json>`; if it does not, a separate set of "Non-fillable fields" instructions applies. Both commands are run from the directory of the file that describes them. That file is `pdf/forms.md`, bundled beside `SKILL.md`, which merely refers Claude to it.